**I was about to script over a Claude Managed Agents session's events to compute per-tool latency and error counts. Is that already available somewhere?**

Yes, in the Console session viewer's Inspector panel, toggled with `d`. The **Tools** tab covers every configured tool and reports call counts, failures and median duration, and it can jump to any call.

When you need the underlying data, switch to the **Events** tab, which lists raw events in server order with JSON for each one. That tab also has a **Deltas** view, with one limit: it covers messages that streamed while the page was open. The viewer is restricted to Developers and Admins and sits under **Managed Agents** -> **Sessions** in the sidebar.